`client.messages().batches().cancel(...)` is the Claude Java SDK method that cancels a Message Batch, a group of Messages API requests that the Batches API processes asynchronously. Its argument is the batch ID, which `id()` supplies from the `MessageBatch` object returned when the batch was created. The return value is also a `MessageBatch`, so it can be assigned to a variable and inspected.

```java
MessageBatch canceled = client.messages().batches().cancel(batch.id());
```

The `MessageBatch` class is imported from `com.anthropic.models.messages.batches`.